The `docker-compose.yaml` file of an MCP tunnel deployment on Claude Platform (research preview) takes `TUNNEL_TOKEN`, the tunnel token, from the host environment and defines no default for it. In the manual flow, where you copy the token from the Claude Console, the cloudflared service lists the variable by name alone:

```yaml
environment:
  - TUNNEL_TOKEN
```

Since the file holds no value of its own, run the export again in each fresh shell and after each reboot of the host:

```bash
export TUNNEL_TOKEN='eyJ...'
```